**Never used the Compliance API before. How do I print a Safety Case's flagged message in Python?** Is the case ID enough?

The case ID (`rvc_...`) isn't what you pass. Look in the Safety Case's `transcripts` list, take the `item_id` of the message you want, and give it to `items.retrieve` in the Python SDK:

```python
import anthropic

client = anthropic.Anthropic()

item = client.beta.compliance.review.items.retrieve("msg_01XFDUDYJgAACzvnptvVoYEL")

print(item.to_json())
```

The call lives under `client.beta`, and the Safety Cases API is in beta. The output holds the stored message and its recorded sender. On Claude Platform, the client finds a `flagged_messages:read` access token through your CLI sign-in or federation settings, so unset `ANTHROPIC_API_KEY`, `ANTHROPIC_AUTH_TOKEN`, and any other overriding variable first.